Six hundred stems of roses were ordered from a wholesaler's website without the florist's say-so. Her Python restocking agent, running `claude-sonnet-5-5` with the SDK's browser toolset (beta), has an approval step that stops only script runs and uploads.

That step is the toolset's `confirm` callable, and the order passed it because the toolset has no "purchase" action. A member is one named browser action, and purchases, sent messages, and accepted terms all happen through ordinary ones like `left_click` and `type`. The name alone never tells `confirm` that money is changing hands. For the florist to approve orders, the callable must also ask about those members:

```python
GATED = {"javascript_exec", "file_upload", "left_click", "type"}
```

`confirm` returns `True` for members outside that set and asks about the rest. Each prompt should show the member, page URL, and input, with characters outside printable ASCII escaped in the last two.